**Edited history passed on Claude Opus 5.5 in staging. Safe to ship?**

*We rewrite old messages, send thinking blocks back, and haven't set any binding options. No errors so far.*

A clean staging run doesn't prove much here. On Claude Opus 5.5, Claude Fable 5.1, and Claude Mythos 5.1 outside the Claude API, Vertex and Foundry, leaving `prefix_mismatch_behavior` unset may or may not produce the history-editing 400 ("The block is bound to a different conversation").

Setting it to `"error"` makes the 400 occur every time history has changed, which shows you where your code edits it:

```
thinking: {type: "adaptive", block_binding: {prefix_mismatch_behavior: "error"}}
```

The `block_binding` field needs the beta header `thinking-binding-controls-2026-08-01`. Use the failures to locate each edit, then change the harness so it stops rewriting history.